A very capable new hire still needs to be told how a team works and what the finished product should look like. Anthropic recommends the same picture when prompting current Claude models such as Claude Haiku 4.5 and Claude 4.6 and later: assume talent, but no knowledge of your norms or workflows. State the format you want, spell out the constraints and make instructions explicit. This advice goes by the name "Be clear and direct".